**Reusing a working stack across an Ankra fleet**

Once a stack runs correctly on one Ankra cluster, it can be saved in a form the rest of the fleet can reuse. Ankra calls the result a stack profile, and it is parameterised. Among the slash commands that the Ankra plugin from the Claude marketplace adds to Claude, the one that performs this capture is `/ankra-profile`.